UTF-8, ISO-8859-1, US-ASCII or none at all: these are the charset choices for the `Content-Type` header when a Claude Enterprise organization uploads a plugin or calls `validate_archive` in the Plugins API. Declaring anything else gets the request rejected with a 400, and dropping or correcting the charset resolves it. The rejection is labeled `unsupported_charset` in `error.details.error_code`.